The `custom-connector` skill in the Claude for Manufacturing plugin sets a reporting rule for its access ladder, the ordered list of ways to reach a plant system. Claude is to record each rung in the connection plan by the call that actually checked it. A rung that could not be checked is reported as not checked, with the reason. Statements such as "I checked your connector directory" or "three connectors are installed on this account" are forbidden unless the account's own connector listing was queried in that run. Whichever tools happen to be loaded in the session do not count as that listing.